A theater's lighting desk has a Go assistant that lets Claude set cues through a function. The function's schema marks the channel number as required, so the developer never checked for it. During a rehearsal test, the function ran with arguments that didn't fit that description, and nothing upstream had objected.

The assistant uses the beta streaming tool runner of the Claude API Go SDK, `client.Beta.Messages.NewToolRunnerStreaming`, with `EagerInputStreaming` set on the cue tool. That runner builds each message and runs the tool calls in it, but it does not validate a tool's input against the tool's schema. The check therefore belongs in the handler, the Go code that executes when the tool is called. Before touching any lights, the handler should confirm for itself that the channel number is present and that the remaining values match what `InputSchema()` describes.